Pruning volumes is the wrong way to reclaim space for self-hosted Claude Managed Agents on Docker Compose, since it can wipe live sessions' files. The safe route removes only the volumes of archived sessions and those past the idle limit, and that removal is permanent. Save needed files first, then archive the sessions you're done with. With a custom project name, export it as `COMPOSE_PROJECT_NAME`. From the folder that holds `docker-compose.yml`, run the cleanup tool, `cma-clean-workspaces`:

```bash
docker compose exec sandbox cma-clean-workspaces now
```